# Design note: network settings for Claude Science on Team and Enterprise plans

**Who decides.** Some plugins in Claude Science, the set of plugins available in Claude, look things up on public websites. A person on a Pro, Max, or Ultra plan usually needs **Allow plugin-listed web requests** and **Use the internet while making files** (in some accounts, **Allow network egress**) on in **Settings > Capabilities**. On Team and Enterprise plans an Owner controls these settings, and also sets **Domain allowlist** in **Organization settings > Capabilities**.

**Plugin lookups.** When the **Allow network egress** and **Allow plugin-listed web requests** toggles are both on in **Organization settings > Capabilities**, code in the cloud can make the requests that a member's plugins list. This holds even when **Domain allowlist** is **None**, so an Owner does not have to loosen the allowlist for plugin-listed requests.

**Packages.** Package installs are a separate choice.

| Goal in the cloud | What the Owner sets |
| - | - |
| Use R or install packages | Turn on **Allow network egress**. If **Domain allowlist** is **None**, change it to **Package managers only**. |
| Block package installs | Set **Domain allowlist** to **None**, and leave package sites out of **Additional allowed domains**. |

**Reach of the settings.** **Domain allowlist** and **Additional allowed domains** are not limited to Claude Science code in the cloud. They also apply to Cowork tasks and to the virtual machine on members' computers. Before removing entries from **Additional allowed domains**, check whether members use a package mirror there, and keep the mirror's host in the list if they do.